`session_revoked` is an activity type in the Claude Compliance API's activity feed, which is read with `GET /v1/compliance/activities`. Its object is named `SessionRevoked`, and it records that a user revoked a specific session. The activity adds no fields of its own. It carries `type` (default `session_revoked`), `actor`, `id`, `created_at`, `organization_id` and `organization_uuid`. Of these, `actor` is required and the rest are optional, and the two organization fields can also be null.

```
GET /v1/compliance/activities?activity_types[]=session_revoked
```